**Do the quoted passages in Claude citations count as tokens?**

*My cited responses come back full of long quotes in `cited_text`. I figure those all count as output, and then again as input when I replay the conversation, so I was going to strip them. Sensible?*

Token counts give you no reason to strip them. In the Claude API's citations feature, `cited_text` counts toward neither total: it is excluded from output tokens when the response is generated, and excluded from input tokens when you send it back in later turns.

The mechanism explains why the feature is light on output. Internally the model writes citations in a standardized format, and that format is then parsed into the cited text and the document location indices. The `cited_text` field is supplied as a convenience.